**Step by step: following one request from Claude to a credentialed host in Claude Tag**

A credential in a Claude Tag Bundle is a stored secret plus the hosts and path prefixes that receive it. The questions below trace whether a request from Claude carries a credential that was added through the Claude Tag API, which is in beta for Claude Enterprise organizations only.

1. **Is the request of a kind that credentials reach?** Requests that domain entries don't cover never get one, although the API accepts their hosts. In an Anthropic-hosted environment, those include requests to GitHub and requests from Claude's fetch tool.
2. **Is it HTTPS on port 443?** That is required. Any HTTP method qualifies.
3. **Does the host match?** `api.example.com` matches itself alone. `*.example.com` matches names beneath `example.com` at any depth, yet not the bare `example.com`.
4. **Does the path match too?** Matching is by leading text. The prefix `/v1/data` catches `/v1/data-2`; the prefix `/v1/data/` catches paths below it and misses `/v1/data`. A prefix is no substitute for the service's permissions, so restrict the secret there as well.
5. **Do several credentials qualify?** Claude Tag picks the first in the order of precedence, and you have no say among credentials at the same level. Two overlaps can't be created within a Bundle, because they return `409`: hosts and path prefixes identical (in any order) to those of a credential that isn't read-only, and any host covered by a read-only credential, whatever the paths.
6. **Did the token response name a host?** For `oauth2_jwt_bearer`, an `instance_url` in the token response, such as Salesforce returns, confines the access token to that URL's host, which must be in `allowed_hosts` or no request gets the token.